**We call Claude through Bedrock. I assumed every cost-saving feature of Anthropic's own API works there too, so can I rank them all?**

Don't assume that. A feature being available on Anthropic's first-party Claude API doesn't establish that it is available on Bedrock, Vertex, Foundry, Claude Platform on AWS, or Claude Models on Google Cloud (Anthropic managed). Check each cost lever against your target platform before you size any savings, and remove the ones that it doesn't support. A lever that can't ship where you run isn't worth a place in the ranking. Keep a record of it, though: list it under "skipped" in your report and give the availability reason, so readers see why it has no estimate.